**Japanese consumption tax (JCT) on Anthropic services**

Japanese consumption tax, abbreviated JCT, is a tax that Anthropic levies on the services it provides to Japanese customers. The rate is 10%, and the effective date is April 1, 2026. Anthropic charges JCT as a separate tax and does so in accordance with Japanese consumption tax law. Anthropic has also completed registration as a qualified invoice issuing business.